**Looking up one member of a workspace in the Claude API**

Retrieving one particular member of a workspace takes two IDs in the Claude API: the workspace's and the user's. Both go into the URL of a GET request:

```
GET /v1/organizations/workspaces/{workspace_id}/members/{user_id}
```

The name of this call is Get Workspace Member. Its trailing `/{user_id}` segment is what distinguishes it from List Workspace Members, which also uses GET but stops at `/members`. The two calls belong to the organization Workspace Members resource.